A `scope` of `{"type": "organization"}` on a `BetaAPIKey` object means that the Claude API key has no Workspace and belongs to the organization. Only two kinds of key can have this scope: an Admin API key, and a principal-bound API key, meaning one that acts as a User or a Service Account. The `BetaAPIKey` object is what the beta Disable API Key endpoint returns.